`session.outcome_evaluation_ended`, `session.updated` and `session.deleted` are Claude Managed Agents webhooks about a session that fall outside its run status. The first means that the outcome grader finished one iteration. The second means that session properties, such as the name or configuration, changed. The third means that the session was permanently deleted; no session object is left to fetch, so the handler treats the event itself as final.